Data once scattered across a dozen different tools and teams now comes together in one place at an organization that made Claude Cowork the center of its operations infrastructure. A workflow automation built with skills by a single person becomes usable by all of that person's colleagues. The organization is Airtree, as featured in the founder stories of Anthropic's Founder's Playbook.